Covered Model is a status that Claude Opus 5.6 has and that Claude Opus 5.5, 5, 4.8, 4.7, 4.6, 4.5 and 4.1, and Claude Sonnet 5, 5.5 and 5.6, don't have. Claude Opus 5.6 requires 30-day data retention, with an exception for organizations eligible to use it with zero data retention (ZDR). Moving from any of those models is therefore a breaking change: on the Claude API, a request to `claude-opus-5-6` that doesn't meet the requirement returns a 400 error.